**What kinds of content can come back from an MCP tool, and can I forward all of it straight to my model?**

Every content object in the `content` array of a Model Context Protocol (MCP) tool result has a `type` field. The types are:

- `text` for text content
- `image` for images
- `audio` for audio
- `resource_link` for resource links
- `resource` for embedded resources

Don't assume you can pass everything through. Not every model accepts all of these types, so your MCP client may need to handle content that its model does not support. If a tool returns an `audio` object and your model doesn't accept audio, dealing with that object falls to the client.